A high school physics teacher is deciding whether her struggling group should get smaller numbers and a shorter data set than the rest of the class. The science reference of Anthropic's `k12-lesson-differentiation` skill gives a default and one conditional exception in rule R6, "Invisible modifications."

By default, numbers, data sets and material quantities are identical across the below, at and above tiers. They may be adjusted for the Below tier only if the investigative structure is fully preserved. This follows R6's principle that every level has the same phenomenon, the same investigation and the same core explanation task, with only the supports differing. The teacher therefore starts with identical values for everyone, and changes them for her Below group only when the structure of the investigation remains fully intact afterward.